**Claude is halfway through a job and I've got a tangential question. I'd hate to throw it off track. Any way to ask without doing that?**

Open a side chat. In Claude Code Desktop, the Code tab of the Claude desktop app, a side chat lets you ask a question without derailing the main thread of your session. It suits something you're curious about, such as "What does this function do?", while the main conversation stays on its task.

Changing what Claude is doing calls for different controls. Click the stop button to interrupt immediately, or type a correction in the prompt box and press **Enter** to send it without stopping the running action.